**Why allowing a host in a Claude Tag Bundle can be refused**

Domain entries in a Bundle allow or block hosts. An attempt to allow a host fails if your organization blocks it with an entry beyond the API's reach, for instance one that is read-only or one inside a Bundle the API can't change. The Claude Tag API, a beta limited to Claude Enterprise organizations, responds with `400` and a message that begins with `match.hosts:` and calls the blocking entry a network rule. The error code is `credential_host_restricted`.